Suppose a Claude Enterprise member belongs to two groups whose custom roles disagree about a connector tool, one granting "Always ask" and the other "Blocked." The role grant that counts is "Always ask," since the more permissive setting wins tool by tool. It is then compared with the organization-wide tool policy, which remains the upper limit. Grants combine this way because connector permissions, like capabilities for built-in features, are additive across a member's roles.